`ask` and `blocked` are `toolPolicy` values in a `managedMcpServers` entry, which defines an organization-pushed MCP server in Claude Desktop on 3P (third-party mode). With `ask`, every call needs approval, and after two hours a scheduled task in the Claude tab skips unapproved calls. With `blocked`, the tool is removed. This fragment applies one of each:

```json
"toolPolicy": { "read_*": "ask", "delete_*": "blocked" }
```